**What is Rockhopper? I saw the name in the Claude marketplace.**

Rockhopper is listed in the Claude marketplace on claude.com, and the listing describes it as "the audit trail and governance layer for every file your team and your AI touch." In practice, that description refers to file history and sign-off: versions, records of who changed what, approval status and comment threads. The integration, called Rockhopper MCP, gives an AI assistant access to that information for governed spreadsheets, presentations and documents. The quoted line is Rockhopper's own description of itself, and it covers both edits made by people on a team and edits made by AI.